**Claude Managed Agents features missing on Amazon Bedrock**

Claude Managed Agents on Amazon Bedrock is a beta service that AWS operates and bills, and it omits several features covered in the guides written for the Claude API. Among the unavailable features are these seven:

- Credential vaults
- Dreams
- Dynamic workflows
- Fast mode
- GitHub repository resources
- Session outcomes
- Webhook notifications

Instructions for any of them don't apply to agents and sessions created through Amazon Bedrock.